**Setting `relaunchEnforcementHours` and `configRecheckIntervalMinutes` in the profile**

`relaunchEnforcementHours` (the relaunch window key) and `configRecheckIntervalMinutes` (the re-check key) go into the managed profile as a pair when a Claude Desktop device on the Enterprise Admin Console needs a relaunch value other than the default. This applies to devices whose profile holds only the network proxy keys, since those devices ignore the console's `relaunchEnforcementHours` and use 24 hours. Set both keys in the profile, whether it is a macOS configuration profile, a Windows registry policy, or `/etc/claude-desktop/managed-settings.json` on Linux.